**`allowedMcpServers` and `allowManagedMcpServersOnly` in Claude Code**

`allowedMcpServers` in managed settings (`managed-settings.json`) is an allowlist of MCP (Model Context Protocol) servers. The entry below allows only the GitHub MCP server and matches it by `serverUrl` rather than by name, since a user can name any server "github". User-added servers that don't match don't load, and that includes every stdio server when the list has only URL entries. `allowManagedMcpServersOnly` set to `true` makes this managed list the only allowlist that applies.

```json
{
  "allowedMcpServers": [
    { "serverUrl": "https://api.githubcopilot.com/*" }
  ],
  "allowManagedMcpServersOnly": true
}
```